# Code review: a script that runs Claude Code on third-party repositories

The submitted script clones a repository the team didn't write and asks Claude Code about it. The author relies on `disableAllHooks` being `true` in the user settings file, `~/.claude/settings.json`.

```bash
git clone "$REPO_URL" target
cd target
claude -p "List the build steps"
```

**Comment 1: the hook setting can be undone.** Project settings take precedence over user settings, so the cloned repository can set `disableAllHooks` back to `false`. Pass the setting for the run itself:

```bash
claude -p "List the build steps" --settings '{"disableAllHooks": true}'
```

**Comment 2: MCP servers will connect.** A `claude -p` session in a never-trusted folder connects every server in `.mcp.json` without asking, approved or not. Seeing a server listed as pending by `claude mcp list` in that folder doesn't mean this run leaves it alone. An SDK session acts the same way, but loads these servers only when `settingSources` includes project settings.

**Comment 3: consider `--bare`.** It skips the project's hooks, skills, custom commands, subagents and `.mcp.json` servers, which addresses both comments above.

```bash
claude -p "List the build steps" --bare
```

Note its limits. The repository's `env` block still applies, and so do helpers such as `awsAuthRefresh` in its settings files. Under `--bare`, Claude Code takes `apiKeyHelper` only from `--settings`, so supply it there if the script depends on one.

**Comment 4: a starting point for settings.** The anthropics/claude-code repository offers starter configurations for common deployment scenarios at https://github.com/anthropics/claude-code/tree/main/examples/settings. Adapt one to this job instead of copying it unchanged.